"Why does my handler never see messages from my other terminal session?" asks Hana, who automates data-pipeline repairs with the TypeScript Agent SDK. Her code inspects only task notifications, and it also logs an error whenever a finished background job shows up without a label.

Both symptoms are expected behavior of the `origin` field. Background events such as a finished task arrive with `kind: "task-notification"` and no `subkind`, so the error should go.

Messages from the cross-session `SendMessage` tool aren't task notifications at all. They carry `kind: "peer"` along with the peer origin fields, such as `from`, `name` and `body`. The similarly named `send_message`, the server-side tool that cloud sessions use, is the one whose messages come as task notifications. Hana needs a second branch for `origin.kind === "peer"`, and Claude Code v2.1.224 or later on macOS and Linux for cross-session peers.